**Q: My MCP-served skill has some template files next to `SKILL.md`. Do I really have to enumerate them, or can I just send `"dynamic"` and let Claude fetch whatever it needs?**

List them, and don't send `"dynamic"`. The `resources` array of a skill entry names each file in the skill's folder once, including `SKILL.md` itself. Every item has three values:

- `uri`, such as `skill://pdf/templates/form.md`
- `digest`, which is `sha256:` followed by 64 lowercase hex digits
- `size`, the byte count

```json
{
  "uri": "skill://pdf/SKILL.md",
  "digest": "sha256:ee6024f82b2b67a88a67e49b6a8e90d82ce5084f5e5df5cb26c7a3c6d392b3ae",
  "size": 89
}
```

Claude uses a loaded skill's file only if you listed it and its bytes match, so an unlisted template goes unused. The TypeScript SDK (`@modelcontextprotocol/server` 2.5.0) can compute the digests for you.